**Q: uptime matters more to us than anything. can the API just carry on when old reasoning doesn't match the chat history anymore? what's the catch?**

It can. Set `prefix_mismatch_behavior` to `"drop_block"`, explicitly and under the header that enables the field. This applies to Claude API models with preserved thinking, for example Claude Mythos 5.1, where every `thinking` block is tied by its `signature` to the `system` prompt, `tools` and messages before it. On a mismatch the request is still served, in degraded form. The catch is that the reasoning after the edit point is lost: one edit to an earlier turn invalidates every thinking block that follows it. Treat `"drop_block"` as a stopgap, and log `input_transformations` so that the drops stay visible.